Dmitri is on call for a shipping-rates connector, a remote MCP server published in the Claude connector directory. He notices that calls from one Claude product are failing often while the others look normal, and he is about to roll back his last deployment.

The pattern deserves a second look first. In the developer portal at claude.ai/directory/manage, the Usage by product table lists 7-day calls, error rate, and latency for each Claude product, such as claude.ai, Claude Desktop, Claude Code, and Cowork. When only one product shows a high error rate, the cause may be a client-side issue on Anthropic's end, not a fault in the author's server. That is a possibility and not a certainty, so Dmitri also checks his own logs before deciding.

He keeps in mind that the metrics are in beta, computed daily, and up to 24 hours behind.